**A note to the new administrator**

Welcome. Part of your role is responding when risk detection in Claude Managed Agents flags one of our agents. Your aim each time is to learn what happened and prevent a repeat.

The work follows a set path. You open the findings, read the finding and check its evidence, pause the agent if it should stop first, apply the fix, and then update the existing sessions.

To begin, click **Review flagged agent** in the email, or go to the **Risk detection** page and select the risk. You'll see the agent's findings arranged by session. Expand one. The agent's act is described under **What Claude found**, and the recommended fix is under **What to do**.

Please learn the consequences of three actions before you use them:

- **Pausing** affects the whole agent. Every running session stops, new sessions are blocked, and the sandboxes of all its sessions end. Resuming won't restore those sandboxes.
- **Archiving a session** is permanent, and the session can lose its files.
- **Dismissing a flag** is also permanent. It is there for flags that are mistakes.

The pause is optional, so use it when the agent needs to be stopped before you change it. Updating existing sessions is a regular step, because they keep the tools that they started with.